Anyone copying Anthropic's sample calls for removing a memory from a memory store will find the same version and beta headers in each one, whether the call goes to `api.anthropic.com`, Claude Platform on AWS or Google Cloud (Anthropic managed). The version sent is `2026-10-21` and the beta is `agent-memory-2026-07-22`. For the Claude API's beta Delete a Memory endpoint, the headers read:

```
anthropic-version: 2026-10-21
anthropic-beta: agent-memory-2026-07-22
```